**`CLAUDE_CODE_MAX_RETRIES` (Claude Code environment variable)**

`CLAUDE_CODE_MAX_RETRIES` overrides the number of times Claude Code retries failed API requests. The default is 10, and the value is capped at 15 as of v2.1.186. Retrying can stop earlier on `529` overloaded errors. The variable isn't the right tool for unattended sessions that need to wait through longer outages. Those should set `CLAUDE_CODE_RETRY_WATCHDOG` instead, which as of v2.1.199 raises the default and removes the cap.

```bash
export CLAUDE_CODE_MAX_RETRIES="15"
claude
```